**Is file editing limited to Opus?**

*I always assumed only the big Opus models could use the text editor tool. We run Claude Haiku 4.5. Are we out of luck, and is there a special editing endpoint?*

You can use it. The text editor tool is available on every model, Claude Haiku 4.5 included, and it is offered through the Messages API. You add it to the `tools` list of an ordinary request, as in this Python SDK call:

```python
import anthropic

client = anthropic.Anthropic()

response = client.messages.create(
    model="claude-haiku-4-5-20251001",
    max_tokens=1024,
    tools=[{"type": "text_editor_20250728", "name": "str_replace_based_edit_tool"}],
    messages=[{"role": "user", "content": "Add docstrings to utils/helpers.py."}],
)
```

Your application then runs the file commands that Claude requests, because the tool is client-side.